Every entity extracted was correct, but many labeled entities were never found: precision was 1.00 on both test documents, while recall was 0.64 for "Apollo 11" (F1=0.78) and 0.38 for "Neil Armstrong" (F1=0.55). Merging name variants through entity resolution changed neither recall figure. Gold names such as Saturn V, Columbia, Gemini 8 and Purdue University remained missed. These results came from the sample run of "Knowledge graph construction with Claude", the Claude Cookbook guide of March 23, 2026, which used `claude-haiku-5-5` for extraction.